Keeping track of a response as its pieces come in is work that the Anthropic Python SDK can do on a developer's behalf. Of the two ways to stream from the Claude API in Python, only one accumulates state during the stream. The other, `messages.create(stream=True)`, supplies raw events with no final-message accumulation. For this reason Anthropic recommends starting with the accumulating helper, `client.messages.stream()`.

```python
with client.messages.stream(
    model="claude-opus-5-6",
    max_tokens=64000,
    messages=[{"role": "user", "content": "Draft a product announcement"}]
) as stream:
    for text in stream.text_stream:
        print(text, end="", flush=True)
    message = stream.get_final_message()
```